**Q: JWT validation rules for grants from self-hosted Claude Managed Agents? Algorithms, headers, claims.**

For a workload authorization grant (the JWT that the deployment signs and exchanges for an MCP server access token), the authorization server verifies these token-level items on each request:

- The signature is `RS256`, `ES256`, `ES384`, or `ES512`, under the key set that you trust for the grant's `iss`.
- The `typ` header is `oauth-wag+jwt`.
- `aud` holds your authorization server's issuer URL.
- `exp` hasn't passed.
- `jti` is new, meaning you haven't seen it before.

These aren't the whole list. You also need to confirm that `iss` and `agent_id` name an agent that the operator listed, and that the agent can have the requested `resource` and `scope`.